Technicians using a field maintenance app photograph crowded wiring diagrams and dashboard screens. Some pictures arrive flipped, others blurry or grainy, and the developer's setup on Claude Opus 4.8 misreads fine details often enough to be a nuisance.

Vision is one of the areas where Claude Fable 5 improves on Claude Opus 4.8. It interprets dense technical images, web applications, and detailed screenshots with substantially higher accuracy, often while using fewer output tokens. Claude Fable 5 is also trained to use bash and crop tools to handle flipped, blurry, or noisy images. For the maintenance app, that suggests two changes: send the diagrams and screenshots to Claude Fable 5, and make a bash tool and a crop tool available to it so that it can work on poor-quality photos with the tools it was trained to use.